Tax season is a bad time for an accountant to be blocked mid-task. An accounting practice's internal tool already spots staff who have used most of their Claude Enterprise allowance, but all it does is color a row red.

The Spend Limits API gives the tool ways to act before the member is blocked. It can raise the cap directly with `POST /v1/organizations/spend_limits`, which sets a per-user override and overwrites any existing one for that user and period. If the member already has a pending increase request, the tool can approve it through `POST /v1/organizations/spend_limit_increase_requests/{id}/approve`, supplying the new `amount`. The third option needs no API call: contact the member.

Both `POST` calls require an Enterprise Admin API key with the `write:spend_limits` scope. They are offered to Claude Enterprise organizations only, not to Claude Platform (Claude Console) organizations.